Keeping two allowlists in sync has become a chore for the developer of a bakery chain's ingredient-ordering agent. One list governs Microsoft Foundry (hosted on Anthropic), and the other governs Claude Models on Google Cloud (Google managed). Both exist to ensure that the chosen model can rethink an order after a supplier lookup.

That ability is interleaved thinking, reasoning between tool calls, and its model support is identical on these two platforms. One list can serve both. The Available models on the Messages API are:

* Claude Fable and Claude Mythos: 5.2, 5.1 and 5 of each, six in total
* Claude Opus: 4.6, 4.7, 4.8, 5, 5.5 and 5.6
* Claude Sonnet: 4.6, 5, 5.5 and 5.6
* Claude Haiku 5.5

Both platforms also have Claude Opus 4.5 and Claude Haiku 4.5 in beta, which need the deprecated extended thinking and the header `interleaved-thinking-2025-05-14`.